Priya runs IT for a logistics firm with two hundred engineers. Her company's LLM gateway is live, and she has been pasting its address into chat whenever someone asks, with each engineer copying it into their own shell profile. She wants one push that configures every laptop.

Claude Code's managed settings file is built for central delivery. An administrator places the gateway variables in the file's `env` block and ships the file by MDM, registry policy, or configuration management:

```json
{
  "env": {
    "ANTHROPIC_BASE_URL": "https://llm-gateway.example.com"
  },
  "apiKeyHelper": "/usr/local/bin/get-gateway-key"
}
```

`ANTHROPIC_BASE_URL` sends Claude Code's model requests to the gateway, and `apiKeyHelper` names a command that fetches the key. If her gateway calls for conditional variables, such as `ANTHROPIC_CUSTOM_HEADERS` for a tenant header, Priya adds them to that same `env` block.